Each question about a Claude Enterprise audit log entry maps to a column. When it was written is in `created_at` (datetime). Who acted is in the `actor_info` dictionary, if that information is available. What happened is in `event`, of type `AuditEventType`, with event-specific details in the `event_info` dictionary. What was affected is in the `entity_info` dictionary, where relevant. Where the event came from is spread across `ip_address`, `device_id`, `user_agent` and `client_platform`, all strings that may be None.